The **API** page under **Organization settings** in claude.ai is where Claude Enterprise organizations create Compliance Access Keys for the Compliance API. The page can be missing from view, or its compliance scopes can be unavailable during key creation. Two causes are possible. Either your role cannot create Compliance Access Keys (a primary owner or an organization owner can), or the Compliance API has not been enabled for your organization.